On Claude Sonnet 5.5, `between_tools` is how a Messages API request turns off thinking, and the model takes it at `high` effort or lower. Claude skips reasoning at the start of the turn. Thinking blocks do not vanish entirely, though, because progress updates are still delivered in that block type. When the request includes no tools, the response is text only. The Python SDK argument is:

```python
thinking={"type": "between_tools"}
```